**New to running a Claude Team plan here. Does everybody have to be on the same kind of seat, or can a few heavy users get more?**

You can mix them. A Team plan has a total seat allocation, meaning the number of seats of each type that your organization holds, and it can combine Standard and Premium, for instance 30 Standard seats and 10 Premium seats. Premium includes everything in Standard plus higher usage limits, so a sensible setup is to give those 10 Premium seats to power users who need extra capacity and leave everyone else on Standard. The assignments aren't permanent either: inside your allocation you can assign people to a seat type and reassign them later as needs change.